**`skill_id` in Delete Skill Version**

`skill_id` is a string path parameter of Delete Skill Version, the endpoint in the Claude API's beta reference that is called as `DELETE /v1/skills/{skill_id}/versions/{version}`. It holds the unique identifier for the skill whose version is being deleted. The format and length of these IDs may change over time, so code that stores or passes a `skill_id` should not depend on a fixed pattern or a fixed number of characters.